**No results file yet, and a judge model in the loop**

A team has a new model-graded eval for its Claude API app, has never run it, and wants a cost figure before starting to iterate. Intuition is not an acceptable input here. They run a small sample to get real token counts, then total `usage` across all cases, counting the judge model's calls along with the app's own. A recent results file would have served in place of the sample. Once priced, those totals give $X, the per-pass cost in a hill-climb estimate.